HIPAA readiness affects customers who run the Enterprise Frontier Safeguards (EFS) beta on Amazon Bedrock or on Claude Models on Google Cloud (Google managed). It can't be had without a Business Associate Agreement (BAA) with Anthropic, and a customer with a BAA currently can't get EFS on either of those platforms. Anyone already using EFS there should therefore consult the Anthropic account team before enabling HIPAA readiness.